**Q: I live in the terminal. Is the MCP Inspector browser-only?**

The browser is only the default. When the MCP Inspector opens there, its Tools tab shows your MCP server's list of tools and the result of each call. Add `--cli` right after `inspector` and you get the same abilities on the command line, one request at a time, with the tool list and results printed for you. Here is a command-line call against a Python server:

```bash
npx @modelcontextprotocol/inspector --cli python path/to/server.py \
  --method tools/call --tool-name find_available_rooms \
  --tool-arg day=2027-03-02 --tool-arg hour=10 --tool-arg people=6
```

The server's log, which the browser shows in the Console tab, appears in the terminal in this mode.